**Q: We're rolling out a different Claude model. Should chats that are already open move over immediately, or finish on the old one?**

Let them finish on the old model and start new conversations on the new one. Model switches belong between conversations, for two reasons.

First, a mid-conversation switch cold-starts the prompt cache, so the cached prefix that the conversation had built up no longer helps. Second, reasoning can be lost. Thinking blocks hold the reasoning a model produced in earlier turns, and where the new model cannot read the previous model's thinking blocks, the conversation runs on without that reasoning.

The same two costs apply to any design that routes one conversation between Claude models, not only to a rollout.